A phone number shows up in a Telnyx availability search, and the user wants to know whether it belongs to their own account. That question joins two topics, number availability and account ownership. In the Telnyx AI plugin from the Claude marketplace, the offline diagnostic that deals with both topics and with this specific question is the skill named telnyx-numbers.